**Q: Does every participant's copy of my Zoom App see the same meeting ID? I'd like to use it as the room name for syncing state.**

Yes, and that is the use recommended by the Collaborate mode guide of the Zoom plugin for Claude, in Anthropic's `knowledge-work-plugins` repository. The Zoom Apps SDK call `getMeetingUUID()` returns an ID that is unique per meeting instance and consistent across all participants:

```javascript
const { meetingUUID } = await zoomSdk.getMeetingUUID();
```

Those two properties let it act as the room identifier for state synchronization. The guide names a Socket.io room, a Y.js document name and a Redis key as places to use it. Its startup example also lists `getMeetingUUID` among the capabilities passed to `zoomSdk.config()`.